# Worked example: reassigning a Windows laptop that ran Claude for M365

Dana's laptop is going to a new hire. Handing a device to another person calls for exporting Claude for M365 data first, as do rebuilds, reimaging, roaming-profile or FSLogix cleanup, and browser policies like `ClearBrowsingDataOnExit`. The technician, Omar, also leaves the Office add-in cache alone: its `Wef` folder holds both the manifest cache and the add-in's storage, so deleting it would wipe chat history.

**Export.** With Office closed, Omar runs the export script into a new output folder, since the script overwrites a previous export in the same place. It ends without errors, but on Windows it can miss a store and still do that. He copies every store under `Wef\webview2` by hand as well.

**Search.** IT once swapped an earlier store onto this laptop and later undid the swap, which moves a store out of the Office folder. Omar searches the drive for names starting with `https_pivot.claude.ai_0`, ignoring the Office and output folders. He finds one set, copies it into a fresh subfolder and notes its path. This set is the only copy of what Dana created during the swap: chats, skills, connector tokens, Claude's memory notes, and Outlook's learned writing style, draft preferences and scratchpad. Her transcripts don't preserve the memory notes or Outlook items, and signing out deleted nothing there. The folders stay until she confirms she needs nothing in them.

**Handover.** Omar stores the copies off the device, outside Dana's profile, and handles them as a secret. After checking that the off-device copy includes every folder, he deletes the moved folders and the local output folder. The add-in's own storage can hold credentials and remains until Dana's operating system profile is removed or the laptop is wiped.